**`BetaBrowserZoomInput` (Claude beta Messages API)**

`BetaBrowserZoomInput` is the input object for `zoom`, one of the browser toolset's tools in the Claude beta Messages API. The tool returns a cropped screenshot of a given region of the browser viewport, scaled up for closer inspection. It is useful for small icons, buttons or text. The area to crop is given in the `region` field.

```json
{
  "region": [0, 0, 200, 100]
}
```